An events lead planning a trade conference is happy to let AI agents take on the legwork. She is less happy about an agent choosing the venue, since that call is hers. She also doesn't want the plan to stall after she decides.

Asana calls its answer human-agent handoffs. As Asana's Claude Marketplace listing describes them, the handoffs run in two directions. Agents do the work and send decisions that need judgment to the person who owns them. Then, when people finish a step, agents pick up the next one.

Applied to the conference, a decision needing her judgment would be sent to her as its owner, and once she completed her step an agent would continue with the following one.